**The 25-item threshold for Notion page properties**

More than 25 entries is the point at which several Notion property types have to be fetched individually. It applies to items in `rich_text` or `title`, to references in a `relation`, and to entries in `people`. Getting the complete results of a `rollup` calls for the same step. The notion plugin's notion-api reference, in the anthropics/claude-tag-plugins repository, directs these cases to the Notion API's single-property endpoint, which is paginated:

```
GET /pages/{id}/properties/{property_id}
```